# Decision Guide: Which Zoom Video SDK Callback Should Hold This Code?

In the Zoom Video SDK for Windows, app logic is placed inside overrides of `IZoomVideoSDKDelegate`, the SDK's callback interface. This guide matches tasks to callbacks according to the delegate methods reference in the Zoom plugin for Claude.

**Are you subscribing to something?** Three callbacks apply, depending on the target.
- Subscribing to self goes in `onSessionJoin`, together with starting audio/video.
- A user's video is subscribed to in `onUserVideoStatusChanged`. The reference warns against doing this in `onUserJoin`, whose job is tracking new users.
- A screen share is subscribed to in `onUserShareStatusChanged`.

**Are you cleaning up?** Resources in general are cleaned up in `onSessionLeave`, while user resources are cleaned up in `onUserLeave`.

**Are you following audio or chat?** Mute and unmute are tracked in `onUserAudioStatusChanged`, and chat messages are handled in `onChatNewMessageNotify`.

**Did something go wrong?** The answer depends on what failed.
- SDK errors are handled in `onError`.
- A failed video subscription is handled in `onVideoCanvasSubscribeFail`.
- A canvas snapshot that cannot be taken due to compatibility is reported to `onCanvasSnapshotIncompatible`.

**Are you waiting for a canvas snapshot?** Success is reported to `onCanvasSnapshotTaken`. The two snapshot callbacks both receive the user, and only the success callback has the `isShare` flag:

```cpp
void onCanvasSnapshotTaken(IZoomVideoSDKUser* pUser, bool isShare) override {
    // snapshot taken successfully
}

void onCanvasSnapshotIncompatible(IZoomVideoSDKUser* pUser) override {
    // snapshot cannot be taken due to compatibility
}
```

Callbacks that hold no app logic remain in the class as empty overrides, since the reference requires every delegate method to be implemented.